Anthropic's standard rate limits for the `/v1/messages` endpoint are the ones that apply to Claude's OpenAI SDK compatibility layer. The layer lets an official OpenAI SDK send Chat Completions requests (`POST /v1/chat/completions`) to the Claude API, mainly to test and compare model capabilities, and those requests follow the standard `/v1/messages` limits.